A wine importer has finally approved the wording rules for its tasting sheets, and the developer wants the storefront to run precisely that approved revision. She needs to know what to write in the request and where the identifier comes from.

The rules are a custom Agent Skill, so she pins its version in the `skills` list of the Messages API `container` value. In Python:

```python
container = {
    "skills": [
        {
            "type": "custom",
            "skill_id": "skill_01AbCdEfGhIjKlMnOpQrStUv",
            "version": "skver_01AbCdEfGhIjKlMnOpQrStUv",
        }
    ]
}
```

The version ID is available in two places: the response to creating the version (the `id` of what `client.skills.versions.create(...)` returns) and the List Skill Versions API. It is a string in every case. If she moves the value into a JSON or YAML settings file, it should be quoted there, even when it looks like a number.